Only two Confluence body formats can be both read and written back: `storage` (XHTML in a string, with `<ac:...>` macros) and `atlas_doc_format`. Legacy wiki markup, named `wiki`, can be written but not read, and it is deprecated. According to Anthropic's confluence-api skill from claude-tag-plugins, a write declares its format in `body.representation`, while a GET asks for one with the `body-format` query parameter.

```
GET /api/v2/pages/{id}?body-format=atlas_doc_format
```